**From unidentified addresses to labelled contacts in TRES Finance**

Labelling unknown counterparties in TRES Finance takes an export, some manual work and an import. The export-3rd-party-contacts skill produces a list of unidentified addresses, and the user adds names and tags to it. Getting the completed sheet back into the address book is the role of tres-import-contacts, a Claude Code skill in the TRES Finance plugin, which also takes address-to-name CSV or XLSX files from elsewhere. Exporting addresses, and browsing or searching contacts already in the address book, fall outside its triggers.